`resolution_id`, prefixed `rsln_`, identifies the decision that a Connector Request's `status` reports in the beta Connectors API for Claude Enterprise. It is the same on every requester that decision answered, and it is null while `pending` or when the decision was made before decisions had identifiers. `resolved_at` gives the time of the decision and is null while `pending`. `created_at` is when the earliest current requester asked, and `latest_requested_at` is when a member most recently asked. All three timestamps are RFC 3339 strings.